**Comparison: what deal-screening extracts and what it tests**

The `deal-screening` skill in the private-equity plugin of Anthropic's anthropics/financial-services repository handles a deal's facts twice. Step 1 collects them from a CIM (confidential information memorandum), teaser or description. Step 2 measures the deal against the fund's investment criteria, which the skill tells Claude to request from the user when they are not known. Each of the ten Step 2 criteria gets a Target, an Actual and a Pass/Fail entry.

| Extracted in Step 1 | Related criteria in Step 2 |
|---|---|
| Company name, location, sector/subsector | Sector fit; geography |
| Revenue, EBITDA, margins, growth rate | Revenue range; EBITDA range; EBITDA margin; growth profile |
| Asking price or valuation: multiple, enterprise value if stated | Deal size / EV; valuation (x EBITDA) |
| Key customers and concentration risk | Customer concentration |
| Management rolling or exiting | Management continuity |

EV stands for enterprise value, and EBITDA for earnings before interest, taxes, depreciation and amortization.

Four extracted items have no row of their own in the screening table. They are the 1-2 sentence description of what the company does, the seller's motivation for selling now, the obvious red flags, and the deal type. For that last item the skill offers five categories: platform, add-on, recap, minority and carve-out.